**How 4-6 pages of valuation writing are divided**

One page each goes to the discounted cash flow analysis with its sensitivity table, the comparable companies analysis with its statistical summary, the investment recommendation, and the key catalysts and risks. Half a page covers the valuation summary and football field (a chart of each method's low-to-high range), and another half page covers precedent transactions when they apply. An executive summary states the price target. This 4-6 page layout is what Task 3 of the initiating-coverage skill in anthropics/financial-services prescribes for the file `[Company]_Valuation_Analysis_[Date].md`.